Twelve Data, a financial market data connector offered in the Claude marketplace, describes its user base in its own listing. The listing states that Twelve Data "is used by thousands of developers, quant researchers, and financial professionals worldwide." The claim names three groups of users and gives their number only as thousands, with no exact figure.